A property-management agent files repair orders through tools on Claude Sonnet 5.5, with this setting on every call:

```json
{"thinking": {"type": "between_tools"}}
```

After a refusal, its code resends the same body to Claude Sonnet 5, and the retry doesn't validate. Claude Sonnet 5.5 is the only model that accepts `between_tools`. The retry has to omit `thinking` or set a type that Claude Sonnet 5 accepts.

The choice affects fallback credit, which a retry redeems by sending a credit token. The token survives only if `thinking` is omitted, and only if the refused request sent the `server-side-fallback-2026-07-01` beta. Switching to another thinking type loses it. To redeem credit later, the developer sends that beta on the original Claude Sonnet 5.5 requests and deletes `thinking` from the retry.